**How do you confirm that a Cloud Storage setup passes Anthropic's checks?**

You ask Anthropic to run them, and a status of `available` on the External Storage (Anthropic's record of your bucket) means that all of them passed. For customer-owned storage on Google Cloud Storage in Enterprise Frontier Safeguards (beta), two equivalent triggers exist. Claude Console users click **Test setup**. Admin API users send a bodiless request, which the Python SDK exposes as `external_storage.activate`:

```python
import anthropic

client = anthropic.Anthropic()
storage = client.beta.organization.external_storage.activate(
    "estrg_01SDCCSbTxrXDpWc1phhtcfK"
)
print(storage.status.type == "available")
```